**Q: My understanding is that the pdf skill in anthropics/skills has Claude use visual estimation for scanned forms and structure data otherwise. Have I got that right?**

Yes, that matches the rule for PDFs without fillable fields. Claude runs `extract_form_structure.py` and checks the resulting `form_structure.json`. When the file contains meaningful labels, meaning text elements that correspond to form fields, the skill directs Claude to "Approach A: Structure-Based Coordinates", which it marks as preferred. When the PDF is scanned or image-based and has few or no labels, Claude is told to use "Approach B: Visual Estimation".